The client-letter skill, part of the legal-clinic plugin for law school clinics in Anthropic's claude-for-legal repository, does not handle bad news. It names three examples: a case closing, an adverse ruling, and telling someone the clinic can't help. In the skill's words, those "need thought, not a template." Its direction for such situations is to flag them for the professor.